**Before I commit to AI Fluency for Students on Claude Academy, can someone tell me the topics and what order they come in?**

The AI Fluency for Students course moves through three stages. It starts with the 4D Framework. After that, it explores two uses of AI that matter to students: AI as a learning partner and AI as a career planning tool. The final stage discusses what it means to be "the human in the loop." You can get this outline from the video in the first lesson, "Welcome to AI Fluency for students", whose objectives include understanding the content that the course covers. Across these topics, the emphasis is on enduring principles, not temporary tips or particular tools.